**Watching threads, grading and outputs in an analyst session**

Delegation, grading and written outputs can all be observed in a single Claude Managed Agents session during Anthropic's research-desk workshop (cwc-workshops on GitHub). In the Claude Console, specialists show up as threads, the grader emits `span.outcome_evaluation_*` events alongside the outcome kickoff, and the agent produces both `scorecard.json` and a note for the desk's memory. With NVDA as the ticker, the note is filed under `/companies/NVDA/`. Such a session is started by entering a ticker and clicking **Analyze** on the app's Scorecards tab.